**Is Linked billing a standalone Claude API setting, and is it safe to ship to production?**

It isn't standalone. Linked billing is part of Claude Platform OAuth, which means you first register an OAuth app for your product, and the billing link operates through that app.

As for production, be cautious. Claude Platform OAuth is a Beta Service: prerelease software offered under your agreement with Anthropic, such as the Commercial Terms of Service, along with the Service Specific Terms. While the beta lasts, its endpoints, parameters, and behavior are subject to change, and Anthropic warns that it might not be suitable for production use.